Budgeting for refused requests on the Claude API starts with asking when the decline happened. If the first model, for example Claude Fable 5.2, declined partway through streaming, normal rates apply to that part. If it declined before producing any output, the answer is in the docs under "How refusals are billed". Whatever the backup model then does is priced as that model's usage, with cache repricing handled automatically by the API. These are the billing terms of server-side refusal fallbacks, enabled by the beta `fallbacks` parameter.